# Decision Guide: Does This Earnings Update Need an XLS Model?

This guide follows Steps 14 and 16 of the earnings-analysis skill in Anthropic's `anthropics/financial-services` repository.

**Is the job an earnings update or an initiation report?** Initiation reports require a full XLS file. An earnings update does not; its primary deliverable is the DOCX report, and the workbook is optional.

**Does a full financial model already exist from initiation?** If so, the optional Step 14 brings it up to date with the quarter's actual results, revised estimates for future quarters and updated valuation.

**Is an XLS being created?** Then it should contain a quarterly model tab, updated annual projections, a revised DCF (discounted cash flow valuation) and an updated comps (comparable company) analysis.

**What is handed over?** Step 16 tells Claude to provide the report as `[Company]_Q[X]_[Year]_Earnings_Update.docx` and all PNG/JPG chart files for reference. The updated financial model is an optional third item, included if one is maintained. The step also supplies this template for a brief summary to the user:

```
[Company] Q[X] [Year] Earnings Update Complete

Results: [BEAT / INLINE / MISS]
- Revenue: $X.XB ([beat/missed] by $XXM or X%)
- EPS: $X.XX ([beat/missed] by $X.XX)

Key Takeaways:
■ [Takeaway 1]
■ [Takeaway 2]
■ [Takeaway 3]

Updated Estimates:
- FY[Year]E Revenue: $XX.XB (prior: $XX.XB, [+/-]X%)
- FY[Year]E EPS: $X.XX (prior: $X.XX, [+/-]X%)

Rating: [MAINTAINED / RAISED / LOWERED] [RATING]
Price Target: $XXX (prior: $XXX) - [+/-]XX% upside

Deliverable: 8-12 page earnings update report with updated estimates and valuation.
```